No promise of support or maintenance may appear in the entries of Anthropic's playground repository for Claude Code, which are shared as-is. The writing in them is also expected to be plain and concise. Claude is given these directions on wording by the `CLAUDE.md` of anthropics/claude-code-playground, the GitHub repository where the Anthropic DevRel team shares Claude Code setups, skills and demos.